**Q: Are there callbacks on the Claude refusal fallback middleware so I can see what it's doing?**

Two SDKs have one, and they fire at different moments. Both belong to the beta client-side middleware that retries refused requests from a fallback list.

In TypeScript, `betaRefusalFallbackMiddleware()` takes `onError`. It is called when a streamed refusal gets through to your code, and its `kind` value is one of `no_credit_token`, `chain_exhausted`, or `request_failed`. If you don't supply a handler, the error is logged.

In PHP, `RefusalFallbackMiddleware` takes `onFallback`, which has no default. It runs ahead of every retry and receives three things: the message that was refused, the fallback entry being applied, and that entry's index.